The formula for a Claude API ramp limit starts from the organization's highest per-minute usage of a model in the recent past and adds a step. This limit caps how fast token usage on the model can grow. It has a ceiling, the organization's rate limit, where it stops rising. It has a floor, a starting amount, which applies even if the model hasn't been used recently. Between those bounds, the limit rises as successful usage grows and comes back down after a period of lower usage.